In "The Founder's Playbook: Building an AI-Native Startup," Anthropic spells out two of the Launch stage exit criteria in operational terms. A product that can handle production workloads has hardened infrastructure, has security and compliance in order, and stays reliable under real production conditions, not just the conditions it was tested for. Operations that run without founder bottlenecks have processes and automation in place, so the founder is no longer the person handling support, triage, sprint planning or reporting.